Q: Got a profile id back from the Claude API in Java. Where does it go on the message request?

A: Set it on `MessageCreateParams` with `.userProfileId(id)`. User profiles are a non-beta feature of the Claude API Java SDK, so the request goes through `client.messages()` and uses the `MessageCreateParams` class from `com.anthropic.models.messages`. The profiles themselves are managed through `client.userProfiles()`, which has three calls: `create(...)` makes a profile and returns the id that you pass along, `retrieve(id)` fetches one profile, and `list()` lists them.

```java
// Managing profiles
client.userProfiles().create(...);
client.userProfiles().retrieve(id);
client.userProfiles().list();

// On MessageCreateParams
.userProfileId(id)
```